**No SDK on this box, only a shell. How would I register a grant credential for our tickets MCP server?**

POST a `wag` credential to the vault on your self-hosted Claude Managed Agents server. This credential type is for workload authorization grants (beta), which get each agent an OAuth token. Put your own vault's ID in place of `<vault_id>`:

```bash
curl -sS --fail-with-body "$ANTHROPIC_BASE_URL/v1/vaults/<vault_id>/credentials" \
  -H "x-api-key: $ANTHROPIC_API_KEY" \
  -H "anthropic-version: 2026-10-21" \
  -H "anthropic-beta: managed-agents-2026-04-01,self-hosted-2026-12-01" \
  -H "content-type: application/json" \
  -d '{
    "display_name": "Tickets",
    "auth": {
      "type": "wag",
      "mcp_server_url": "https://mcp.example.com/tickets",
      "scope": "tickets:read"
    }
  }'
```

The `anthropic-beta` header carries both betas. If you use single sign-on, drop the `x-api-key` header and send `Authorization: Bearer <token>` instead. Check that the scope you sent appears in the response.